**Fetching ten Zoom users' IDs and emails from a shell**

To pull the `id` and `email` of the first ten Zoom users from the command line, put the GraphQL text in a JSON `query` string, send a bearer token in the `Authorization` header, declare the content type as `application/json`, and POST it. The destination is the single endpoint of the Zoom GraphQL API (beta), and the command is the cURL example in the GraphQL reference of the partner-built Zoom plugin in Anthropic's knowledge-work-plugins repository.

```bash
curl -X POST https://api.zoom.us/graphql \
  -H "Authorization: Bearer ${ACCESS_TOKEN}" \
  -H "Content-Type: application/json" \
  -d '{
    "query": "query { users(first: 10) { edges { node { id email } } } }"
  }'
```